**Key re-enabled. Do the failed calls replay, and did retention pause?**

Our encryption key for a Claude Platform workspace was disabled over a weekend. It's back on. I expected failed requests to be rerun and the retention clock to have been frozen.

**Answer:** Neither happens. After you re-enable a revoked or disabled customer-managed key (CMEK), or restore Anthropic's access to it, requests that failed in the meantime aren't retried, so your application has to send again any work it still needs. Retention periods keep running while the key isn't working, so the weekend counted toward them. What re-enabling ends is Anthropic's inability to decrypt the data your key protects. A CMEK is a key held in your own key management service, available through Enterprise Frontier Safeguards (beta) or Enterprise Data Controls.